**My MCP server asks for user input partway through a tool call. What does Claude see if nobody answers in a non-interactive Claude Code run?**

A request like that from an MCP server is called an elicitation. Claude Code 2.1.310 (October 23, 2026) changed the error for this case: an MCP tool call times out in a non-interactive session while the server's elicitation is still unanswered. The error now tells Claude two things, that no answer came and that it should not repeat the call. The change applied to that combination of a timeout, a non-interactive session and an unanswered elicitation.